**If I bring only a CA to a Claude Enterprise MCP tunnel, am I also on the hook for rotating the proxy's cert?**

You aren't. In the "your own CA" option, the tunnel stack's setup component issues the server certificate and renews it. Your share is creating the certificate authority (CA), after which an Owner or Primary Owner adds it in claude.ai. Two points deserve attention before you pick it. First, the CA key is in the deployment, so this option doesn't suit you if the key must be kept out. Second, the setup component's renewals cover the server certificate, while replacing the CA in time remains your job, as it is under every option.